A jump from $260 to $360 in monthly Claude API credits is what a team sees after adding a third Premium seat to a plan that had three Standard seats and two Premium seats. The higher amount arrives with the next cycle's deposit. These figures show how the shared API credit pool of a Claude Team plan tracks seat count, up to its $500 monthly cap.